**I'm new to this and a bit nervous. If Claude writes an outreach campaign with Apollo.io, I get to look it over, right?**

Right. The Apollo.io connector for Claude can draft personalized, multi-step email sequences and create them in Apollo for the user's review. A sequence is a series of outreach emails arranged in several steps. The wording in Apollo's Claude marketplace listing is "Draft personalized, multi-step email sequences and create them in Apollo for your review," so the drafted sequence is placed in Apollo, where the user can check it. The listing describes a related safeguard for a separate action: contacts are added to existing sequences with the user's confirmation.